A scheduled CA check is required for a Claude Enterprise MCP tunnel because Compliance API alerts are not enough by themselves. CA stands for certificate authority. Run the check after setup and then at regular intervals:

1. List the fingerprints of the CAs that the tunnel's installs use.
2. Compare that list with **Certificates** on the tunnel's page.
3. Resolve any CA that nobody can account for.